**Why would a cost search refuse to run mid-tier Claude at high effort? It might score really well.**

Its score cannot matter if it costs more than the incumbent, the cheapest model and effort cell that has already passed your quality floor. The model × effort walk therefore prunes such cells without running them. A real frontier-hard migration program did run the mid tier's high-effort cell, and paid real money only to learn that it was priced above the incumbent. Pruning relies on a cost projection: the tier's token prices times a measured token profile matched to the candidate's effort. A pruned cell is deferred and not deleted, so re-admit it if the projections recalibrate.